The outcome of a plugin security scan appears in the activity feed of Anthropic's Compliance API (`GET /v1/compliance/activities`) once the scan has finished. Five results are possible in the `verdict` field: `fail`, `pass`, `unknown`, `unspecified` and `warn`. The record names the scan in `scan_id` and can state which plugin and version were scanned through `plugin_id`, `plugin_name` and `plugin_version`, though those three may be missing or null. The activity type to look for is `claude_plugin_security_scan_completed`.